**How do I know when I've fetched all the connector usage results?**

Check `next_page`. A response from the Claude API's Get Connector Usage endpoint (`GET /v1/organizations/analytics/connectors`) has two top-level fields. `data` is an array of per-connector activity rows, and `next_page` is a cursor for the following page. When there are no more results, `next_page` is null, and that is your signal to stop. An empty final response would have this shape:

```json
{
  "data": [],
  "next_page": null
}
```

The cursor is an opaque string, so treat it as a token and don't parse it. Organizations on a Claude Enterprise plan can call the endpoint with an API key that has the `read:analytics` scope.